An undefined-method error stops a cinema chain's PHP job at the last step. The film synopses were submitted to Claude as a group and processing finished, but the line meant to fetch the output fails, because the developer guessed the method name and wrote `$client->messages->batches->results($batch->id)`.

That method doesn't exist in the Claude PHP SDK. For the Message Batches API, `resultsStream()` is the only results method. It takes the batch's ID, and its return value is iterated with `foreach`:

```php
foreach ($client->messages->batches->resultsStream($batch->id) as $entry) {
    if ($entry->result->type === 'succeeded') {
        echo $entry->customID, ': ', $entry->result->message->stopReason, "\n";
    }
}
```

The call belongs after polling `$client->messages->batches->retrieve($batch->id)` has shown `processingStatus === 'ended'`. Since entries can appear in any order, the job should link each synopsis to its film through `$entry->customID`.